**When to treat a Claude Office add-in gateway host as compromised**

Rotating every reachable credential is among the steps required, before anything else runs on the machine, if a gateway host for the Claude Office add-ins meets either of two conditions. One is having installed PyPI version 1.82.7, 1.82.8, or 1.107.0 of the proxy, each of which carried credential-stealing malware and must not be installed. The other is having pulled or started a Docker image tagged `v1.107.0`, `latest`, `main-latest`, or `main-stable` on October 21, 2026, when those tags pointed to a compromised image for part of the day. These are LiteLLM's March 2026 and October 2026 incidents; follow LiteLLM's steps for them.